A law librarian is asked by the partners at his firm which research materials stand behind a legal AI product that can be added to Claude. The product is Thomson Reuters CoCounsel Legal, and its connector listing in the Claude marketplace answers in one sentence: "CoCounsel Legal delivers fiduciary-grade agentic AI, built on the authority of Westlaw and the guidance of Practical Law."

That sentence names two foundations. Westlaw is credited for its authority, and Practical Law is credited for its guidance. When the librarian reports back, he can quote "fiduciary-grade agentic AI" as the listing's own description of CoCounsel Legal, since the phrase is a claim that the listing makes about the product. He can add that using the connector requires a CoCounsel Legal license.